**How to set, test, and remove organization instructions in Claude**

Organization instructions are custom instructions that Claude follows for everyone in a Team or Enterprise organization, in chat, Claude Cowork, and Claude Code.

**Before starting.** Check your role. You need to be at least an Owner, which means an Owner or a Primary Owner on a Team or Enterprise plan. People in lower roles can neither edit the instructions nor view them.

**To set the instructions:**

1. Find the Organization instructions section.
2. Type your instructions into the text area. The limit is 3,000 characters.
3. Click "Save changes."
4. Allow time for the update. A change may take up to an hour to take effect across Claude products.

**To test them:**

1. After saving, start a new conversation with Claude.
2. Ask several different types of questions, so that you see the instructions working across a range of topics.
3. Compare each reply with what you wrote. If you saved "Use bullet points for lists with three or more items," ask for something that produces a list of that length and check the format.

**To remove them entirely:**

1. Return to the Organization instructions section.
2. Clear everything from the text area.
3. Click "Save changes."

Removal uses the same text area and the same button as setup, and because it is a saved change, it may also need up to an hour to take effect.